A jeweler wants a three-slide post for her new rings but has attached a single picture to the brief.

When a template has more image slots than the brief has photos, the canva-creator skill in Anthropic's small-business plugin tells Claude to build the manifest, its inventory of the assets needed, slot by slot. One row per design, such as "Carousel — needs Hero_Image", leaves the gap unseen, and unfilled slots silently show Canva's stock landscape. Claude is to state the gap explicitly, as in the gotchas file's example:

```
The "3-product carousel" template has 3 image slots. The brief gave me
1 photo. How should I fill the other 2?

1. Reuse the same photo across all 3 slots
2. I'll send you 2 more photos
3. Pick a single-image template
```

The skill has Claude wait for the jeweler's choice before generating anything.